**When a requested connector cannot be enabled anywhere**

Members of a Claude Enterprise organization may be waiting on a connector that the connector directory has stopped listing or does not offer to their organization. Neither the Admin API nor an owner in claude.ai can enable it, so the members' Connector Request should be denied to give them an answer. An attempt to approve it with `POST /v1/organizations/connector_requests/{directory_connector_id}/approve` gets HTTP 400 and the error code `connector_unavailable`. That endpoint is in the Connectors API, which is in beta and closed to Claude Console organizations and to organizations that have HIPAA readiness enabled.